A site reliability engineer named Tomás has installed Anthropic's Engineering plugin and needs to write up the steps for restarting a stuck job queue. He is unsure what to type so that the plugin's writing help comes into play.

The plugin's `documentation` skill, from the repository anthropics/knowledge-work-plugins, lists the phrases that trigger it: "write docs for", "document this", "create a README", "write a runbook" and "onboarding guide". For his task, Tomás can say "write a runbook" and then describe the queue restart. The exact words are not the only route. The skill's description also says it applies when the user needs help with any form of technical writing, and it names API docs, architecture docs and operational runbooks as examples. A request from Tomás for help with an operational runbook therefore falls within its scope.